To keep an experimental workspace off its AWS KMS key, a weather-alert service drafts an extra policy statement and plans to append it below the one from Anthropic's setup, leaving the original untouched.

The way to limit a customer-managed encryption key (CMEK) to specific Claude workspaces is a replacement. The existing `AllowAnthropicCMEKCrypto` statement is swapped for a version whose condition reads:

```json
"Condition": {
  "StringEquals": {
    "kms:EncryptionContext:anthropic:org_uuid": ["<ORGANIZATION_UUID>"]
  },
  "StringEqualsIfExists": {
    "kms:EncryptionContext:anthropic:compartment_uuid": ["<COMPARTMENT_UUID>"]
  }
}
```

Two things get filled in: the Anthropic organization ID, and the compartment ID (the identifier that the policy uses for a workspace) of every workspace that uses the key. The experimental workspace stays unlisted and so can't use it.

One exception applies. If the weather service's key already protects data, the policy needs one more statement in addition to the replaced one.